SlickTrip, a travel plugin in the Claude marketplace, does not sell tickets and takes no payment. Its role at purchase time is a handoff. When the user is ready to buy, SlickTrip lists the sellers currently offering that itinerary or hotel stay, then sends the user to the checkout run by the airline or the seller.